**Do I generate an ID for an outcome myself in Claude Managed Agents? The event I send has nowhere to put one.**

No, the server assigns it. In Managed Agents (beta), you send `user.define_outcome` with `type`, `description`, `rubric` and optionally `max_iterations`. The event is then echoed back on the session's event stream with two server-assigned additions: `outcome_id` and `processed_at`. Read the ID from that echo. The same field name, `outcome_id`, appears on the grader's events, such as `span.outcome_evaluation_start` and `span.outcome_evaluation_end`, which mark when the grader begins and finishes scoring an iteration of the agent's work against your rubric.